# Advisor ranking in Claude Code

The advisor tool, now deprecated in Claude Code, lets the session's main model consult a second model during a task. Claude Code ranks models by capability for this role and accepts an advisor only if it ranks at or above the main model.

From lowest to highest, the main models are ordered Haiku 4.5, Sonnet 4.6, Opus 4.6, Sonnet 5 or Haiku 5.5, Opus 4.7 or Opus 4.8, Sonnet 5.5, Sonnet 5.6, Opus 5 or later, Fable 5, Fable 5.1 and Fable 5.2. Family names don't settle the order: Haiku 5.5 stands above Opus 4.6, and Sonnet 5.5 stands above Opus 4.8.

| Main model | Advisors it accepts |
| - | - |
| Haiku 4.5 or Sonnet 4.6 | Fable, Opus, Sonnet, Haiku 5.5 |
| Opus 4.6 | Fable, Opus, Sonnet 5 or later, Haiku 5.5 |
| Sonnet 5 or Haiku 5.5 | Fable, Opus 4.7 or later, Sonnet 5 or later, Haiku 5.5 |
| Opus 4.7 or Opus 4.8 | Fable, Opus 4.7 or later, Sonnet 5.5 or later |
| Sonnet 5.5 | Fable, Opus 5 or later, Sonnet 5.5 or later |
| Sonnet 5.6 | Fable, Opus 5 or later, Sonnet 5.6 |
| Opus 5 or later | Fable, Opus 5 or later |
| Fable 5 | Fable 5.2, Fable 5.1, Fable 5 |
| Fable 5.1 | Fable 5.2, Fable 5.1 |
| Fable 5.2 | Fable 5.2 |

The choices narrow toward the bottom of the table. Once Fable is the main model, Claude Code applies no Opus or Sonnet advisor at all. Fable models need Fable access, and some pairings need a minimum Claude Code version: Haiku 5.5 in either role needs v2.1.293 or later, and Sonnet 5.5 advising Opus 4.7 or Opus 4.8 needs v2.1.287 or later.